**Q: When I type a loose question into the enterprise-search `search` skill, what is Claude supposed to pull out of it before searching?**

Five things, according to the skill's instructions in Anthropic's enterprise-search plugin. Intent comes first: whether you want a decision, a document, a person, a status update or a conversation. Entities are the people, projects, teams and tools you mention. Time constraints are recency signals such as "this week", "last month" or specific dates. Source hints are references to a particular tool, such as "that email" or "the doc". Last are explicit filters typed into the query, such as `from:` or `after:`. A request to find "that email" from "last month" therefore carries both a source hint and a time constraint.